A father on his school's parent committee asked what happens when someone types something inappropriate into a classroom AI tool and nobody is watching. For ClassDojo, the education app that uses Claude, safety was paramount because of its responsibility to protect children's data and maintain trust. Brendan Kereiakes, ClassDojo's Product Lead for Core, Growth & Teacher AI, described Claude's behavior in Anthropic's ClassDojo case study: "Claude handles inappropriate prompts gracefully, maintaining context better, and staying within age-appropriate guardrails without constant supervision." A prompt is the text a user gives the AI, and guardrails are limits on what it will produce. The father brought the quotation to the committee as ClassDojo's assessment, adding that safety was one of three reasons, with tone and accuracy, that ClassDojo selected Claude after evaluating multiple models.